**Q: I count my Claude agent's silent steps so I can prompt it for a status update. I have thinking display set to "omitted", which I figured doesn't affect the counting. Right?**

It does affect it. On the Claude API, `display: "omitted"` leaves every `thinking` block empty. A counter that treats thinking text as a sign that Claude spoke never sees any, so the count comes out wrong. The reminder pattern uses `"updates"`, under which any `thinking` block with text is a progress update. Change the parameter in your Python call to `client.beta.messages.create`:

```python
thinking={"type": "adaptive", "display": "updates"},
```

The `"updates"` setting is in beta, so also include `thinking-display-updates-2026-08-18` in `betas`.